**Q: Why am I seeing `review-crew / people (stacked)` instead of the normal check name?**

Your pull request goes into a branch other than the default one. For such stacked pull requests, the pull request review crew in anthropics/claude-quickstarts puts its count of required approvals on a separate check, `review-crew / people (stacked)`. That way a pass earned against another branch never satisfies the required check on the default branch.

One exception exists. When GitHub itself keeps the stack, and ties the pull request to a stack whose base is the default branch, the default branch's required checks apply to every layer. In that case the crew sets the ordinary `review-crew / people` check on the pull request.